Before themes from qualitative research are written up as findings with supporting evidence, they pass three tests and receive a definition. The tests ask about sufficient evidence for each theme, distinctness between themes, and a coherent story across them. Each theme is then given a clear name and a description of 1-2 sentences. The synthesize-research skill in the product-management plugin of Anthropic's anthropics/knowledge-work-plugins repository calls these stages of thematic analysis theme review and theme refinement.